Four hex codes, `#0066ff`, `#00ffff`, `#1e1e1e` and `#ffffff`, form one of the palettes in the theme-factory skill that Anthropic publishes in its anthropics/skills GitHub repository. In order, they are named Electric Blue, Neon Cyan, Dark Gray and White. The theme that groups these colors together is Tech Innovation, a bold, modern, high-contrast theme meant for cutting-edge technology presentations.